**Q: Which callbacks carry chat messages and errors in a Zoom Video SDK app on Windows?**

In the Zoom plugin's Windows example, part of Anthropic's knowledge-work-plugins repository, both arrive on the class derived from `IZoomVideoSDKDelegate`. Incoming chat comes through `onChatNewMessageNotify`, whose `IZoomVideoSDKChatMessage*` argument yields the sender's name with `msg->getSendUser()->getUserName()` and the text with `msg->getContent()`. Errors come through `onError`, which receives a `ZoomVideoSDKErrors` value named `errorCode` and an integer named `detailErrorCode`. The example prints both events to the console.

```cpp
void onChatNewMessageNotify(IZoomVideoSDKChatHelper* helper,
                            IZoomVideoSDKChatMessage* msg) override {
    std::wcout << L"[CHAT] " << msg->getSendUser()->getUserName()
               << L": " << msg->getContent() << std::endl;
}

void onError(ZoomVideoSDKErrors errorCode, int detailErrorCode) override {
    std::cout << "[ERROR] Code: " << errorCode
              << ", Detail: " << detailErrorCode << std::endl;
}
```